Once supplied, `confirm` runs ahead of every call that the browser toolset is about to execute, including routine members such as `left_click` and `type`. Its reach is not limited to `javascript_exec` and `file_upload`. In this beta class from Anthropic's Python and TypeScript SDKs, filtering is your callable's job:

```python
GATED = {"javascript_exec", "file_upload"}

def confirm(context: BetaConfirmContext) -> bool:
    name = context.member
    if name not in GATED:
        return True
    ...  # ask a person and return the answer
```

If the toolset has no `confirm`, calls run with nothing asked.